To give every user's spans the same label, such as `deployment.environment=prod`, an administrator edits the taskpane URL in the Claude for M365 manifest, escaping `&` as `&amp;` for the XML. Position in the URL matters: each time the add-in loads, the browser passes values that follow `?` to `pivot.claude.ai`. A label that identifies a person or a team therefore belongs after `#`:

```text
https://pivot.claude.ai/?otlp_endpoint=https://otel-collector.example.com#otlp_resource_attributes=team.name=platform
```

The key in both placements is `otlp_resource_attributes`, which applies only when users do not sign in with a Claude account.